**Which Claude API control changes what**

A developer who wants to govern whether Claude produces thinking blocks ahead of its reply needs the `thinking` parameter. Someone who wants more or less work invested across the whole response needs `effort` instead. A third goal is adjusting how often and how deeply Claude reasons while it runs in adaptive thinking mode, where Claude chooses when to think. That goal also leads to `effort`, because in adaptive mode thinking frequency and depth are part of the overall work that the effort level controls.